**Effort, speed and region compared: the `model` attribute of `anthropic_beta_agents`**

In the Anthropic Terraform provider's `anthropic_beta_agents` data source, `items.model` holds the model identifier and configuration of each Claude Managed Agents agent. Its string `id` names the model that powers the agent. The other three read-only attributes, `effort`, `speed` and `inference_geo`, differ in what they govern, in their type, and in what happens when nobody supplies a value.

`effort` describes how hard Claude works on each inference call. It has five levels: `low`, `medium`, `high`, `xhigh` and `max`. Unlike the other two settings it is not a plain string, because each level appears as its own nested attribute. When no effort is supplied, the value is resolved at save time to the per-model default, and so the attribute is always present.

`speed` is the inference speed mode, a string with two available values, "standard" and "fast". Its default is `standard`. The `fast` mode provides significantly faster output token generation at premium pricing. Not all models support `fast`, and an invalid combination is rejected at create time.

`inference_geo` is a string naming the geographic region for model inference. Its fallback lives at the workspace level: when it is unset, requests fall through to the workspace's `default_inference_geo`.

The three fallbacks therefore come from three places. The default for `effort` depends on the model, the default for `speed` is the fixed value `standard`, and the fallback for `inference_geo` belongs to the workspace.